Every Friday, product manager Kenji copies the same sentence from a sticky-note app, opens Claude, starts a conversation, and pastes it in: a request to summarize the week's release notes. He would prefer a single click that sets this up while still letting him adjust the wording before anything is sent.

The new-chat deep link in Claude Desktop for macOS, Windows, and Linux does that. A deep link is a `claude://` URL that opens the app at a specific place, and `claude://claude.ai/new` opens a new chat. Adding the optional `q` parameter prefills the prompt field with URL-encoded text:

```
claude://claude.ai/new?q=Summarize%20this%20week%27s%20release%20notes
```

The text waits in the prompt field for Kenji to review and send, so he can add details first. Text in `q` is truncated to roughly 14,000 characters. Leaving `q` off opens a new chat without prefilled text.